**Q: If I unlink Microsoft 365 from Claude for a while, will I have to bother IT again to get it back?**

Usually you won't. Reconnecting a work or school account to Claude's Microsoft 365 connector doesn't require admin reapproval as long as your admin's consent is still active. That consent is the one-time grant a Microsoft Entra Global Administrator gave for your tenant. To unlink, find Microsoft 365 in your connected services and click "Disconnect." Doing so removes Claude's access to your Microsoft 365 data. When you want it back, connect again and sign in with your work or school account.